**Delimiter handling in tres-import-contacts**

The tres-import-contacts skill in the TRES Finance plugin for Claude Code tries two delimiters when it parses a CSV of contacts. It starts with a comma. If the resulting header row does not contain the expected columns (Contact Name, Contact Address and Contact Tag), it parses the file again with a semicolon, the separator that is common in CSV exports from European-locale versions of Excel.